**Health and medical as a restricted topic in smart reports**

Health and medical is a restricted topic in Claude smart reports, the Claude Enterprise feature that reports on how a team uses Claude. It covers physical or mental health, pregnancy, medical leave, medication, therapy, and substance use. Because the topic is restricted, two always-on guardrails apply. Custom questions can't ask about it, whether adapted from a template or newly written, and sessions Claude identifies as involving it go into aggregate analysis only, with no session summary.